Copying bug counts by hand from each pull request's Checks tab is how Dmitri, a team lead, fills in his weekly report. He wants a shell command that prints them.

Code Review, the managed service in which Claude reviews GitHub pull requests, stores the counts in the first line of the `output.text` field on its `Claude Code Review` check run. With the GitHub CLI, Dmitri fills in the repository owner and name and replaces `CHECK_RUN_ID` with that run's ID:

```bash
gh api repos/OWNER/REPO/check-runs/CHECK_RUN_ID --jq '
  (.output.text | split("\n") | first
 | scan("^<!-- code-review-severity: (.*) -->$")[0] | fromjson)?
  // error("no severity line")'
```

The command prints one count per severity, with keys in alphabetical order, such as `{"nit": 1, "normal": 2, "pre_existing": 0}`. The `normal` key holds the number of Important findings. To print only that number, Dmitri adds `| .normal` before the closing single quote.